A reconciliation specialist has many wallet, chain and protocol pairings to look up, and sending one request for each is tedious. The `tres-asset-balance-validation` skill in the TRES Finance plugin for Claude Code groups them with GraphQL aliases, labels such as `a1:` and `a2:` that let one query hold several `getStatelessWalletsPositions` calls. Each alias covers one wallet+platform+application combination:

```graphql
query {
  a1: getStatelessWalletsPositions(walletIdentifiers: ["0x..."], platform: ETHEREUM, application: "aave-v3") {
    walletIdentifier displayName positionType platform id
    children { symbol amount assetIdentifier fiatValue }
  }
  a2: getStatelessWalletsPositions(walletIdentifiers: ["0x..."], platform: ETHEREUM, application: "verse") {
    walletIdentifier displayName positionType platform id
    children { symbol amount assetIdentifier fiatValue }
  }
}
```

Batches have a ceiling. The skill keeps each batched query to about 6 aliases at most to avoid timeouts, so longer lists are divided among several queries.